**Decision Guide: Which Anthropic Bots Should Your Site Allow?**

A website owner does not face an all-or-nothing choice about Anthropic's web access. Anthropic runs three distinct robots so that owners can see what each one does and set preferences separately. ClaudeBot gathers public web data for model development, Claude-User retrieves content at users' direction, and Claude-SearchBot supports web search. Preferences are set in robots.txt, the site's file of crawler rules.

**Should Claude be able to fetch your pages when someone asks it a question?** Claude-User is the agent Claude may use to access websites in that moment, and your setting decides whether these user-initiated requests can reach your site. Allow it if you want your content retrieved in response to user queries. Disabling it stops that retrieval and may make the site less visible in user-directed web search.

**Should your content be indexed for search?** Claude-SearchBot analyzes online content as it navigates the web, in order to make search responses more relevant and accurate. Allow it if search presence matters to you. Disabling it prevents indexing for search optimization, and the site's visibility and accuracy in user search results may decline.

**Is your concern only how much crawling occurs?** In that case, limit the bot instead of blocking it. Anthropic supports Crawl-delay, an extension to robots.txt that is non-standard:

```
User-agent: ClaudeBot
Crawl-delay: 1
```

A recipe site that wants to be found by people using Claude, for example, would leave Claude-User and Claude-SearchBot enabled and decide about ClaudeBot on its own terms.